A graduate student in education research has just downloaded Anthropic's code for its teaching skills. He wants to read how the skills are written, and he hopes to reuse the evaluation approach for a project of his own. His question is which folder to open for each purpose.

The README of anthropics/k12-teacher-skills describes two directories. The `plugin/` directory holds the main skill content, bundled as a plugin. It also includes teacher-focused third-party MCP servers, which are available for users to enable. The `evals/` directory contains the evaluation framework, along with guidance on adapting it to one's own use case.

To study a skill such as `k12-lesson-prep`, he should look in `plugin/`. For his own project, `evals/` is the place to start, since it covers both the framework and how to adapt it.